**What the client sends back: replies in a Claude Managed Agents multiagent session**

A multiagent session in Claude Managed Agents (beta) contains many threads, yet replies from the client are addressed to tool calls and not to threads. An approval is a `user.tool_confirmation` event that names the call in `tool_use_id`. The output of a custom tool, which is a tool the client runs, is a `user.custom_tool_result` event that names the call in `custom_tool_use_id`. The server uses that id to find the right thread. A subagent's request arrives with a `session_thread_id`, which tells the client where it originated and is left out of the reply.

In Python, the approval path inside the stream loop is short:

```python
if event.evaluated_permission == "ask" and event.id not in confirmed:
    confirmation = {
        "type": "user.tool_confirmation",
        "tool_use_id": event.id,
        "result": "allow" if approve(event) else "deny",
    }
    client.beta.sessions.events.send(session.id, events=[confirmation])
    confirmed.add(event.id)
```

The block runs for each tool-use event. `confirmed` is a set of the ids already answered in this session, so no call is confirmed twice. `approve()` is the developer's function. It asks a person or applies a rule, and it denies when nobody is attending.

Timing matters as much as addressing. With async tools, each call is answered at its own event rather than from an idle. The threads of a dynamic workflow run also post their calls to the primary thread, and the client answers them on arrival instead of holding them until a `requires_action` idle.

One kind of content travels in a single direction. The client may receive `[{"type": "redacted"}]` as an advisor's message, but it cannot send a `redacted` block. Any event containing one is rejected with a 400.